**Build** > **Models** is the area of the Foundry portal that leads to the API key for a Claude deployment in Microsoft Foundry. Go there, open the deployment, and select its **Details** tab to see the key. This lookup is the first step when requests come back with `401 Unauthorized` or `Invalid API key`: check that the key shown in the portal matches the one your application sends.